**My read is that LG CNS expects better modernization results to come from the model and its own tooling improving together, not from the model alone. Is that right?**

Yes. In Anthropic's case study, the LG CNS team treats the model and the harness around it as two layers that compound. The harness is the orchestration layer that LG CNS built around Claude Code to link steps such as legacy analysis, code generation, testing, and verification. Hyosup Bae, Director and Head of Build Center at LG CNS, offered this forecast: "The model gets more capable, the harness becomes more sophisticated, and as the two evolve together, the quality and scale of modernization outcomes we can deliver to customers will continue to improve." It is Bae's expectation about future work, not a measured result.